Adding an organization to your trusted organizations in Claude Managed Agents (beta) makes its access tokens and API keys work in your sandboxes just as the session organization's do. It is meant for sandbox code that has to use another organization's credentials. Malicious code in a sandbox can send your data to a trusted organization, so add only those you trust with everything in your sandboxes. Two kinds of Claude API call must move out regardless: calls that fail with a key from any organization, and calls that trigger a Claude Code routine in another organization, trusted or not.